**Q: Someone emailed me a lease as a PDF. Can Claude actually open that file from my inbox, or does it only see the message text?**

Claude can open the file itself. Through the Gmail connector, which links a Gmail account to Claude, it can download a file attached to one of your emails, such as a PDF or an Office file, and then read it or work with it. For your lease, you could ask Claude to pull the attachment and summarize it.

There are limits if you use Claude through an organization. Opening attachments isn't available in every organization. It also isn't available when an organization has set reading email to need approval, or when it blocks reading email.